# Support reply: "Where did my search limit go?"

**Customer message.** We prototyped a market-research helper on the Messages API with `claude-opus-5-6`, capped at five searches. We are now trying Claude Managed Agents and cannot find where to put the cap. Did we miss a setting?

**Reply.** You did not miss one. The two products expose web search differently.

In the Messages API, web search is something you opt into. You list it in `tools` with a versioned `type` and the name `web_search`, and its settings sit on that entry. Your Python prototype probably contains something like this:

```python
tools=[{"type": "web_search_20250305", "name": "web_search", "max_uses": 5}]
```

That `max_uses` value is an enforced ceiling on the number of searches in a turn. A ceiling is useful because one request is not necessarily one search. Claude decides from the prompt when a search is called for, the API carries it out and hands back the results, and this cycle can repeat several times before Claude closes its turn with a cited answer.

In Managed Agents, web search is already switched on as part of the agent toolset, so there is nothing to add. It comes without three things, however: `max_uses`, `citations` and `cache_control`.

If your helper depends on `max_uses` or `citations`, the Messages API tool is the one that provides them. A system prompt works differently from a cap: it steers Claude toward searching more readily or toward answering directly, while enforcement is the job of `max_uses`.